Meridian Connector for QuickBooks, listed on the Claude marketplace, has four tools that deal with attachments and uploads: `create_attachment_upload`, `create_payload_upload`, `get_attachment` and `delete_attachment`. The plugin lets Claude read from and write to QuickBooks Online, and its listing names uploading and attaching receipts and supporting files to QuickBooks transactions among the things that users can do with it.